After a merger, a sports-statistics company runs Claude in two clouds. One on-call engineer debugs both deployments and wants a trail of requests that touch the match-report instruction folders.

Those folders are Agent Skills, and on both platforms the cloud provider's own logs audit Skills API requests once they are turned on. For Claude Platform on AWS, the engineer turns on AWS CloudTrail data events. For Claude Models on Google Cloud (Anthropic managed), the setting is Data Access logs in Cloud Audit Logs.

The Google Cloud logs have a gap: they can miss actions taken in the Claude Console. To see those, turn on the Compliance API and use its Activity Feed, which records the creation and deletion of Skills and Skill versions. Operations that happen while the Compliance API is off aren't recorded and can't be recovered.